**The create request as the moment of commitment in Claude Managed Agents**

Much about a session, the stateful run of an agent in an environment, is settled by the single request that creates it. Consider this call in the TypeScript SDK, made right after `agent` was returned by `client.beta.agents.create()`:

```ts
const session = await client.beta.sessions.create({
  agent: { type: "agent", id: agent.id, version: agent.version },
  environment_id: environmentId,
  async_tools: { type: "enabled" },
  title: "Hello World Session",
});
```

The `agent` object names both an ID and a version, so the session is pinned to the version just created. The `async_tools` value permits the agent to read messages and carry on working while its tool calls run. Had the line been absent, async tools would be off for this session with no way to enable them later. Turning them on alters how the client answers calls, so the client has to be written for it.

Other choices share that deadline. `vault_ids` is create-only. A `budget` can be changed or removed afterward but never added. The `resources` array attaches files, GitHub repos and memory stores to the container at startup, and for memory stores it is the only route, because `resources.add()` cannot attach them.

The request can also begin the work. As written above, it registers an `idle` session that waits for a separate request carrying its first event. Adding the optional `initial_events` array removes that second request: the events are processed in order, and a non-empty list creates the session directly in `running`. Validation is all-or-nothing, so one invalid event rejects the request and no session is created.